### Counting attempts with default settings

**Question.** Capacity planning. Anthropic Go SDK, stock client. Worst case, how many HTTP attempts per call, and on which errors?

**Answer.** Three: the original request and up to two retries. For most methods, `client.Messages.New()` among them, these failures are retried:

- connection errors
- timeouts
- 408 Request Timeout
- 409 Conflict
- 429 Too Many Requests
- 5xx server errors

Some create methods, such as `client.Beta.Agents.New()`, are more conservative in order to avoid duplicate resources. They retry only on a 429 response or when the SDK couldn't connect and so never sent the request. The count itself is adjustable with `option.WithMaxRetries()`, whose default is 2.